**I figured I could read people's ratings and comments on Smart Reports through the Claude compliance activity feed. Which event holds them?**

The feedback event doesn't contain them. `claude_insights_report_feedback_submitted`, listed by the Compliance API endpoint `GET /v1/compliance/activities`, tells you which Smart Report was rated. It leaves out both the ratings themselves and the member's written comment.

The event appears when feedback on a Smart Report (an aggregate analysis of the organization's usage) comes from any of three people: an organization admin, the delegate who ran the report, or a member the report was shared with. A delegate is a member the organization allowed to run reports on a limited scope.